**Exact label for someone else's work under the claude-code-playground CLA?**

The wording is "Submitted on behalf of a third-party: [named here]". It appears in section 7, "Third-Party Work," of the Individual Contributor License Agreement (CLA) v2.2 for Anthropic's claude-code-playground repository, and the marking has to be conspicuous.

The label applies to work that is not the contributor's original creation and that the contributor submits to Anthropic, PBC separately from any Contribution, which is the agreement's word for the contributor's own original work of authorship. Marking is one part of such a submission. Section 7 also has the contributor identify the complete details of the work's source and of any license or other restriction they are personally aware of.